Direction depends on which stream you are reading in a multiagent Claude Managed Agents (beta) session. Take the primary thread. When another agent asks the session's agent a question or delivers a report, the message is incoming, and the stream shows `agent.thread_message_received`. When the session's agent assigns work or follows up with another agent, the message leaves this thread, and the stream shows `agent.thread_message_sent`.